**Which beta flag unlocks long context on Claude Opus 5.6? I can't find the new one, and I'm porting a Claude Opus 4.7 app.**

There is no flag to find. Claude Opus 5.6 serves its full context window of 1M tokens without a beta header, so a Messages API request needs no opt-in to use all of it. If your Claude Opus 4.7 application sends a beta header for the 1M token context window, remove it during the migration. The cleanup is the same for code moving to Claude Opus 5.6 from Claude Opus 4.6: delete any header that was sent for that purpose.